**List files, audit each one, return the results**

Discovering route files and then checking each for missing authentication takes only a few JavaScript statements in Claude Code:

```javascript
export const meta = {
  name: 'audit-routes',
  description: 'Audit every route handler for missing auth checks',
}

const found = await agent('List every .ts file under src/routes/.', {
  schema: { type: 'object', required: ['files'], properties: { files: { type: 'array', items: { type: 'string' } } } },
})

const audits = await pipeline(found.files, file =>
  agent(`Audit ${file} for missing authentication checks.`, { label: file }),
)

return audits.filter(Boolean)
```

The `schema` makes the first subagent return a `files` array of strings, which feeds one labeled subagent per file. Empty `null` slots are filtered out before returning. This is a typical saved dynamic workflow, and its `meta` block calls it `audit-routes`.